A tech lead named Sam filled the project's instruction file for Claude Code with six screens of history and style advice. The one rule that matters most, never deploying from the wrong branch, sits in paragraph nine and keeps being missed.

That file, `CLAUDE.md`, is loaded automatically by every Claude Code session. It should hold things that tooling can't enforce and that a new teammate would get wrong on day one, and it should stay under two screens, because longer files get skimmed.

When it isn't followed, it is either too long or vague, or the rules are buried in prose. Sam trims it to the rules that matter and moves the hard ones near the top in imperative language ("Never X. Always Y."):

```
Deploy from release, not main.
All IDs are strings.
Never call the DB directly from a route handler.
```